**Q: I leave a background Claude Code session waiting on `/loop` overnight. I heard it now survives updates instead of getting restarted. Is that true?**

Yes, since Claude Code 2.1.290. Background sessions waiting on a scheduled wakeup (`/loop`) are now left running through updates and through low memory. The reason is that being restarted or shut down in those situations could silently lose the wakeup.

That release also changed how a busy background session takes commands sent from `claude agents`. `/model`, `/effort` and `/rename` now apply right away, without a confirmation. Before 2.1.290 they took effect when the turn ended.